Prompts like "Help me prepare for a cloud certification," "I want to get better at negotiation," or "Teach me SQL for product management" each state a learning intent in ordinary language. Stating the intent naturally is the way to start, since activation happens automatically once a learning goal is detected. All three are example prompts from the Claude plugin marketplace listing for Learn with Coursera, a plugin whose catalog tools require the Coursera connector.